**Moving a Claude Opus 5 app from Microsoft Foundry to AWS. Which model ID do I put in the config?**

That depends on which AWS offering you pick, since there are three IDs in play. Claude Platform on AWS uses the same ID you already have on Microsoft Foundry, while the two Amazon Bedrock options add prefixes:

```text
Claude Platform on AWS             claude-opus-5
Amazon Bedrock                     anthropic.claude-opus-5
Amazon Bedrock (bedrock-runtime)   global.anthropic.claude-opus-5
```

The unprefixed `claude-opus-5` is also the ID on the Claude API and on Claude Models on Google Cloud, in both the Google managed and Anthropic managed variants. So of the seven platforms that offer Claude Opus 5, five share the plain ID and only the Bedrock pair differs.